**Q: I remember that Crunched got company write-ups down from 8 hours to about 1 hour. Do I have that right?**

Not quite, because the 1-hour result belongs to a different task. According to Anthropic's case study on Crunched, the AI Excel analyst for finance and consulting professionals, company write-ups dropped from 8 hours to 20 minutes. Financial spreads were the task that fell to 1 hour, from 8+ hours. Both are results for Crunched's customers with Claude Sonnet 4.5. The case study presents them as workflows that showed dramatic improvements, alongside the broader figure that customers reported: over 50% time savings on Excel modeling tasks.